Getting an `in_progress` status back after submitting a batch to Claude does not prove that the requests in it are well formed. Each request's `params` object, which contains its Messages parameters, is validated asynchronously by the Message Batches API, and validation errors come back once the whole batch has finished processing. To confirm that the input is built correctly without that wait, verify the request shape first with the Messages API.